Suppose an agent built on the Claude Messages API uses strict tool use and gets back a response containing tool calls, but the output doesn't match the agent's schema. The agent must not run those calls, and it should not keep the response either. The signal for this rare situation, which also applies to structured outputs, is the `stop_reason` value `schema_enforcement_failed`. Models later than Claude 5.5 can return it in `stop_reason`, the field that says why generation ended.